**Q: Okay, I've cloned anthropics/claude-quickstarts and I'm looking at the `agents` project. How do I actually make an agent and ask it something?**

Import the `Agent` class from `agents.agent`, construct it, and call its `run` method with your prompt as a string. The README's usage example passes four arguments: `name`, `system` (the system prompt), `tools` and `mcp_servers`.

```python
from agents.agent import Agent
from agents.tools.think import ThinkTool

agent = Agent(
    name="MyAgent",
    system="You are a helpful assistant.",
    tools=[ThinkTool()],
    mcp_servers=[
        {
            "type": "stdio",
            "command": "python",
            "args": ["-m", "mcp_server"],
        },
    ]
)

response = agent.run("What should I consider when buying a new laptop?")
```

The result of `agent.run(...)` is stored in `response`. In this example, `ThinkTool()` is a local tool and the dictionary describes an MCP server.